**Q: `inference_geo` pin wrong on a live session. Fixable in place?**

No. In Claude Managed Agents (beta), the `inference_geo` pin belongs to the agent's model configuration, and the model configuration can't change mid-session. A session update reaches only `tools` and `mcp_servers`.

The pin can be controlled at two earlier points. The first is when you save the agent, which puts the pin in the agent's model configuration. The second is when you create a session: a `model` override can set the pin, or clear it, for that single session. To get a different pin than the live session has, create a new session with the override, or with an agent saved with the pin you want.